**Q: Can I choose both my main model and a Haiku model for Claude Code on Google Cloud's Agent Platform?**

You can set the two together on Agent Platform (formerly Vertex AI). `ANTHROPIC_MODEL` selects the primary model, and `ANTHROPIC_DEFAULT_HAIKU_MODEL` names the Haiku model, which is the variable to set when you want Haiku for background tasks such as session title generation. In Bash or Zsh:

```bash
export ANTHROPIC_MODEL='claude-opus-4-8'
export ANTHROPIC_DEFAULT_HAIKU_MODEL='claude-haiku-4-5@20251001'
```

In PowerShell:

```powershell
$env:ANTHROPIC_MODEL = "claude-opus-4-8"
$env:ANTHROPIC_DEFAULT_HAIKU_MODEL = "claude-haiku-4-5@20251001"
```

Pick a Haiku model ID that is available in your project, since Haiku may not be enabled in every project or region.